# Three customers, three ways into the Compliance API

Anthropic's Compliance API lets security, legal, and compliance teams audit activity, retrieve or delete content, and send events to downstream tooling. How far it reaches varies with the way a customer is set up.

**A startup with one Claude Console organization.** Nothing sits above this organization, which makes it standalone and places it outside any Claude Enterprise tenant. It authenticates with Admin API keys and can read its Activity Feed with a key that has the `read:compliance_activities` scope. The content endpoints (chats, files, projects, project attachments, sessions) are not for it, because they serve Claude Enterprise data only. Its rate limit is 600 requests per minute, counted for that organization alone.

**A manufacturer on Claude Enterprise.** Its tenant has a single parent organization that centralizes identity. Linked beneath it are claude.ai organizations, used for chatting and storing content, and Claude Console organizations, used for managing Claude API workloads. A Compliance Access Key that covers the parent and carries the relevant scope pulls organizations, users, roles, and groups from all of them through the directory endpoints. The 600 requests per minute are counted for the parent organization and shared by every `/v1/compliance/*` endpoint.

**A software vendor on Claude Platform on AWS.** This customer creates no Compliance Access Key and no Admin API key. To read the Activity Feed or call the Safety Cases API, it uses the platform's base URL and credentials. A vendor on Claude Models on Google Cloud (Anthropic managed) does the same with that platform's credentials and its base URL without the workspace.